**I'm new to this and thought desktop extensions just let Claude open files. What else on my computer can they touch?**

Files are one of four categories. Desktop extensions are installable packages that run Model Context Protocol (MCP) servers locally for Claude Desktop, and the local resources they can reach include:

- **The filesystem:** An extension can access it directly for code editing and Git operations.
- **Installed tools:** An extension can integrate with locally installed software like Docker, IDEs and databases.
- **Desktop applications:** An extension can control them via local APIs.
- **Hardware:** An extension can integrate with hardware for specialized workflows.

All four are local resources that remote connectors cannot reach, which is a main reason to pick a desktop extension.